A project manager at an architecture studio wants the written recap of each Zoom client call copied into the studio's project notes. One recap came from a test call, and she wants it gone.

The Summaries tag of the Zoom Meetings API handles both tasks. The Meetings reference in the Zoom plugin for Claude lists three operations in it:

```
GET    /meetings/meeting_summaries            Listmeetingsummaries
GET    /meetings/{meetingId}/meeting_summary  Getameetingsummary
DELETE /meetings/{meetingId}/meeting_summary  Deletemeetingorwebinarsummary
```

The first lists an account's meeting or webinar summaries. The second gets one meeting or webinar summary, and the third deletes one. The list path uses the plural `meeting_summaries` and takes no ID, while the single-item path uses the singular `meeting_summary` after `{meetingId}`. Each name on the right is an operation ID, and the paths follow `https://api.zoom.us/v2`.